The error handling in Sam's C# batch job is a pile of string matching: it catches an exception from the Claude API, searches the message text for keywords, and guesses what went wrong. It is equally vague about why a response stopped.

The Anthropic C# SDK has structured replacements. Version 12.10.0 (2026-03-31) added an `ErrorType` property to API error exceptions, so Sam can branch on that property instead of on message text. Version 12.11.0 (2026-04-01) added structured `stop_details` to message responses and enabled gzip decompression in the client. Sam needs 12.11.0 or later for all three.

One later change matters for beta messages. Version 13.25.0 (2026-12-22) made `StopDetails` return the `BetaStopDetails` union there, so the type must be checked first:

```csharp
message.StopDetails?.TryPickRefusal(out var refusal) == true ? refusal.Category : null
```